# On-call handover: paused agent on a Kubernetes cluster

**System:** self-hosted Claude Managed Agents, Kubernetes deployment
**State at handover:** one agent paused after it pushed to the wrong branches. A pause interrupts the agent's running sessions and refuses new work until someone unpauses it.

**Open question: is the retention clock still running?**

On Kubernetes, `dispatcher.retentionDays` counts the idle days of a session's files. Those days start again from zero under one condition only: the dispatcher recorded the pause. Two details decide whether it did.

1. The dispatcher looks every 5 minutes.
2. It makes a record of a pause only while `dispatcher.retentionDays` is greater than `0`.

Unless both worked in our favor, assume that idle time went on counting through the pause. Please also confirm which release the cluster runs. On anything other than the latest release, someone has to check whether this setting can delete files while the pause is still in effect.

**Task for the next shift: save the files for the investigation**

Each session's `/workspace` lives in a volume called `workspace-<sandbox-name>`. The variable part is the sandbox's name. Searching volume names by session ID follows the wrong pattern for Kubernetes.

Two routes lead to the files:

- Where the pod is still running, copy from the pod.
- Otherwise, mount the volume read-only and copy from the mount. Expect to need this route, since a pause ends the sandboxes of the agent's sessions, idle ones included.

On both routes, pick a tool that leaves symbolic links unfollowed. `tar` is a suitable one.